A portrait studio's gallery-caption tool has its Claude key typed as a string in `Program.cs`. The freelancer taking over wants it out of the code, yet the tool must run both on her own machine and on a server that exposes the key under its own variable name.

The C# `AnthropicClient` can be built in two ways, and neither should involve a hardcoded key. The default constructor is preferred for local development. It resolves `ANTHROPIC_API_KEY`, `ANTHROPIC_AUTH_TOKEN` or an `ant auth login` profile from the environment:

```csharp
AnthropicClient client = new();
```

Setting `ApiKey` is meant only for cases where a specific key must be injected, as on the server:

```csharp
AnthropicClient client = new() {
    ApiKey = Environment.GetEnvironmentVariable("MY_API_KEY") ?? throw new Exception("MY_API_KEY is not set")
};
```

Once `ApiKey` is set, even to null, the client stops reading an `ant auth login` profile.